**Q: I'm new to building on Zoom. What are my options for getting a meeting's details and then reacting to what happens in it?**

The partner-built Zoom plugin for Claude, in the GitHub repository anthropics/knowledge-work-plugins, includes a guide called "Retrieve Meeting Details and Subscribe to Events" that covers this choice. It compares five integration patterns: Webhooks (server-side HTTP events), WebSockets (server-side WebSocket events), the Meeting SDK (client-side events inside a meeting), RTMS (real-time media events for bots) and the Reports API (historical data fetched by polling). Each pattern is rated on four criteria: latency, scope (account-level or meeting-specific), setup complexity and the use it suits best. All five begin with the plugin's `zoom-rest-api` skill, which retrieves the meeting.